**My signing key has to live in Azure Key Vault. What do I set up in Azure before authenticating to the MCP Registry?**

Use the Azure CLI to sign in, pick a subscription, create a resource group and a vault, and then create an ECDSA P-384 signing key in that vault:

```bash
az login
az account set --subscription "${MY_SUBSCRIPTION}"
az group create --location westus --resource-group "${MY_RESOURCE_GROUP}"
az keyvault create --name "${MY_KEY_VAULT}" --location westus --resource-group "${MY_RESOURCE_GROUP}"
az keyvault key create --name "${MY_KEY_NAME}" --vault-name "${MY_KEY_VAULT}" --curve P-384
```

`MY_SUBSCRIPTION` can hold either the subscription name or its ID. These Azure steps are identical for both domain-based methods of the official MCP Registry (currently in preview): DNS authentication, which uses a TXT record, and HTTP authentication, which uses a hosted file. Only the `mcp-publisher login` command that follows differs.